**We turned on `oidc.use_proxy: true` for the Claude apps gateway and allowlisted our IdP's hostname in the proxy. Isn't that enough?**

No. With `oidc.use_proxy: true` (v2.1.227 or later), the Claude apps gateway resolves each identity provider (IdP) hostname itself and asks the proxy for the resulting address. The proxy must permit `CONNECT` to the IP address of the issuer and of every host named in the IdP's discovery document.

Allow the gateway's remaining outbound requests in the proxy too, such as upstreams, telemetry and Google group lookups.

If your proxy refuses `CONNECT` to IP addresses, two options send hostnames instead: proxy-only egress (v2.1.277 or later) and `CLAUDE_GATEWAY_IDP_CONNECT_BY_HOSTNAME=1` (v2.1.331 or later). With either, the gateway no longer checks the address a proxied hostname resolves to, so the proxy must refuse unsafe destinations.